**Granting an exception for a floating MCP package**

Sometimes a marketplace entry's MCP server launches a floating, unpinned package that a consumer has reviewed and decided to except. Exceptions are written per package in a file inside the consumer's repository, following the line format given in `action.yml`. Partial coverage is not enough, since an entry keeps its finding if even one of its floating specs fails to match an adjudicated prefix. The file is handed to the pin check of scan-plugins, the GitHub Action in anthropics/claude-plugins-community, through the `launch-shape-waivers` input.